Sessions in Claude Managed Agents (beta) are stateful resources, each one a running agent instance performing a task. Their transcripts persist until you delete them. You keep control over this data through the API, where a session can be deleted at any time. Files that you uploaded can also be deleted whenever you choose, and that is a separate action from deleting sessions.